An Azure administrator at a construction company deployed Claude Sonnet 4.6 for the estimators' spreadsheets. Project managers now want help with their email too, but their messages fail.

The company uses Foundry direct, the connection path in which the Claude add-in calls a Microsoft Foundry resource directly. Claude Sonnet 4.6 is enough to connect, but Claude for Outlook doesn't support it. Outlook needs a supported model deployed in Microsoft Foundry under its default deployment name, which is one of these:

```
claude-opus-4-7
claude-opus-4-8
claude-opus-5
claude-opus-5-5
claude-sonnet-5
claude-sonnet-5-5
```

The administrator deploys one of them and keeps the default name, because Outlook ignores a deployment with any other name. The add-in checks deployments only when it connects, so users whose messages still fail need a new sign-in, which deletes their saved Outlook conversations and writing style, along with what Claude learned about their writing.